**Q: A colleague mentioned a Code with Claude session where a career software engineer shipped a few tools with Claude Code over a couple of years. I think it was called "What happens when domain experts can finally build". Have I got the story right?**

The title is right, but the person and the timeline are different. According to the session's description, the builder was a cognitive science professor with 20 years of research in expertise, decision-making, and learning. The description says this professor used Claude Code to ship three production tools, and that the work took six months. The 20 years refers to research in cognitive science. Jason Tangen of the University of Queensland was the listed speaker for the session, which was on the Builder stage.